**How to plan a sprint and keep it moving**

These steps follow the stakeholder-update skill in Anthropic's product-management plugin, which describes sprint or iteration planning as committing to work for the next sprint and aligning on priorities and scope.

**Run the planning meeting**

1. Review the last sprint: what shipped, what carried over, and what was cut.
2. Set priorities. Bring a proposed order; do not ask the team to prioritize from scratch.
3. Work out capacity, meaning how much the team can take on after accounting for PTO (paid time off), on-call and meetings.
4. Commit by selecting backlog items that fit both capacity and priorities. Push back on overcommitment, because it is better to commit to less and deliver reliably.
5. Flag any cross-team or external dependencies.

Make sure that every item has a clear owner and clear acceptance criteria, and call out any item that is underscoped or has hidden complexity.

**Run the stand-up**

The stand-up, or daily sync, surfaces blockers, coordinates work and maintains momentum. Ask each person for three things: what they accomplished since the last sync, what they are working on next, and what is blocking them.

Spend your attention on blockers, which the skill calls the highest-value part of stand-up. Track them and follow up on their resolution. Hold the meeting to 15 minutes and take any discussion that emerges offline. If there is nothing to sync on, cancel the stand-up out of respect for people's time.